Ableton Knowledge, the plugin for asking Claude about Ableton products, has the developer tier "Verified" on its Claude marketplace listing. The marketplace explains the tier this way: "Verified plugins come from developers whose identity Anthropic has verified." The tier concerns who the developer is, and the listing names Ableton as the plugin's maker.